**Protecting edits before retrying release preparation**

Changes made to a new release's `.env` or `compose.config.yaml` are lost whenever the release preparation commands run again, since every run replaces both files. Anyone upgrading self-hosted Claude Managed Agents on Docker Compose should keep a copy of such edits before a retry and stay in the terminal used originally. How much to repeat depends on the command that failed: after correcting a `tar` failure, the whole set of commands runs again.